Requests for new tools outpaced what IT could build, so sellers and sales operations staff waited for tools they knew would help. Anthropic's case study describes this backlog as part of the challenge World Wide Technology (WWT) faced before its teams built with Claude. Feeding the backlog was a directive from the CEO, in place since 2023, that each executive own a plan for growing AI in their area. About 50 WWT leaders review progress on Monday mornings.